Following a colleague's setup notes, a developer at a wind-farm monitoring company prepares to run agent tools on the company's own machines. The notes say to give the worker an environment key and attach a memory store to each session. This project, however, is on Claude Platform on AWS.

Both steps differ there. In Claude Managed Agents, a `self_hosted` environment means the agent's tools execute on the developer's own worker rather than in a container that Anthropic provisions. On Claude Platform on AWS, that worker authenticates with IAM instead of an environment key, so the key step in the notes is replaced by IAM authentication.

Sessions there also can't attach memory stores. The developer needs to remove that step and design the turbine-log agent without relying on a memory store.